A data engineer named Wen is setting up a connector in her company's dashboard software to fetch skill adoption numbers from Anthropic. The connector form has two blanks she is unsure about: how the key should be sent, and which version string to put in.

Anthropic's example request for the Claude API's Get Skill Usage endpoint, `GET /v1/organizations/analytics/skills`, answers both. The key travels as a bearer token in the `Authorization` header, and the `anthropic-version` header is set to `2026-10-21`:

```
Authorization: Bearer $ANTHROPIC_API_KEY
anthropic-version: 2026-10-21
```

In the connector, Wen replaces `$ANTHROPIC_API_KEY` with her real key. That key needs the `read:analytics` scope, and the endpoint serves organizations on a Claude Enterprise plan.